**Q: Since Zoom's GraphQL is v3 and REST is v2, I take it the plugin's REST skill treats v3 as the current API and v2 as the old one?**

No, the labels don't support that reading. The `build-zoom-rest-api-app` skill in the partner-built Zoom plugin (anthropics/knowledge-work-plugins) states that it is "Based on Zoom REST API v2 (current) and GraphQL v3 (beta)". REST v2 is the one marked current, and GraphQL v3 is marked beta. The skill describes GraphQL as an alternative query API, served from a single endpoint at `/v3/graphql` rather than under `/v2/`, with cursor-based pagination. Its examples are in `examples/graphql-queries.md`.